**Q: What if one item in my quote is something I've never priced before? Does the whole proposal stall?**

No. When a line has no comparable past job in the owner's history and nothing in the rate card, the output template for proposal-builder, in Anthropic's Small Business plugin, tells Claude to show the proposal as complete except for that gap. The line stays blank, the total is written as the priced amount plus the open item, and the request to the owner is kept trivial: one number. The template's made-up example:

```
## Proposal — Corwin & Bay, controls upgrade

**USD 12,400 + controls integration** · Everything priced except one line.

Line 4 — Controls integration: $______

No comparable in your history and nothing in the rate card. Give me a number
and this is ready to go. Everything else is built.
```